**Memo to an Engineering Lead: Build Options in Claude for Financial Services**

Anthropic lists three main deployment paths for Claude for Financial Services, and two of them involve engineers directly. The first path is ready-made apps like Claude Enterprise and Claude for Microsoft 365. The second is Claude Code, a terminal-based coding agent meant for engineering teams, whose uses include updating legacy systems. The third is the API, through which a firm builds Claude into its own trading, risk, KYC (know your customer), and underwriting systems. On this last path, Anthropic describes building agents that prepare KYC and underwriting work for the team's review.

Some of that work has a prepared starting point. Anthropic supplies agent templates for four jobs: pitch books, credit memos, KYC screening, and fund accounting. They come in two forms. In Claude and Claude Code they are available as plugins, and for Claude Managed Agents they are available as a cookbook.

One customer testimonial on Anthropic's financial services page gives a figure for an agent that a company built itself. It begins, "75% of our engineers now save 8 to 10+ hours every week using our open source AI agent for creating SQL queries (codename goose)." The same company said that the Claude family performed the best on the tasks it cared about measuring. Both statements are that customer's own report about its own engineers and tasks, and the testimonial refers to the Claude family as a whole without identifying a version.